Meeting SDK Component View, which renders a real Zoom meeting inside a web page's layout, has a minimal architecture of four ordered actions in the Zoom plugin's "Custom Meeting UI (Web)" guide. The browser UI fetches a signature from the backend, creates a client, initializes it, and then joins the meeting.

```text
Browser UI
  -> fetch signature from backend
  -> ZoomMtgEmbedded.createClient()
  -> client.init({ zoomAppRoot })
  -> client.join({ signature, sdkKey, meetingNumber, userName, password })
```